**Q: If Claude writes my shopping list on my Mac, how do I get it onto my phone for the store? Do I have to set something up there as well?**

Nothing needs setting up on the phone. When Claude for Desktop on a Mac uses its "Read and Send iMessages" and "Read and Write Apple Notes" extensions, the reading and writing take place on the computer. iCloud handles the rest: if Messages and Notes both sync over iCloud, your phone keeps in step with the Mac.

That sync is the one condition. With it in place, you can ask Claude on the Mac to save a recipe and shopping list to Apple Notes, then open the Notes app on your phone when you're ready to shop.